An entry in `phases` is a phase that a dynamic workflow declared, not a guarantee that it will run. In Claude Managed Agents (beta), a listed phase may never start, even in a run that completes, and nothing is sent for it. The events `workflow_run.phase_started` and `workflow_run.phase_ended` say which phase is open, not whether its work finished. How the run ended comes from the run's end event, `workflow_run.status_ended`.